A developer new to a legal technology team has been handed a repository and told to look at its helper programs before touching deployment. He wants to know where they are and what they are called.

In Anthropic's Claude for Legal repository (anthropics/claude-for-legal), they sit in the top-level `scripts/` directory, alongside the plugin directories, `external_plugins/` and `managed-agent-cookbooks/`. The repository's README lists five files there:

```
scripts/
  deploy-managed-agent.sh
  validate.py
  orchestrate.py
  lint-tool-scope.py
  test-cookbooks.sh
```

Two are shell scripts, `deploy-managed-agent.sh` and `test-cookbooks.sh`, and three are Python files, `validate.py`, `orchestrate.py` and `lint-tool-scope.py`. For the details of Managed Agent deployment, such as `agent.yaml` and per-agent security notes, the README points to `managed-agent-cookbooks/`.